**Q: What's the minimum an Anthropic federation rule should check to let exactly one Azure managed identity call the Claude API?**

For v2.0 Microsoft Entra tokens, check two claims. The rule's `audience` field must always equal the token's `aud` exactly, which is the client ID of the audience app registration (the `<APP_ID>` GUID). Then match `oid`, the managed identity's object ID. That is the default, and it authorizes one specific identity.

```json
{
  "aud": "<APP_ID>",
  "oid": "9f8e7d6c-1a2b-3c4d-5e6f-...",
  "azp": "<IDENTITY_CLIENT_ID>"
}
```

The token excerpt above also shows `azp`, the calling identity's client ID. Matching it authorizes every workload that shares one app registration. A managed identity's `azp` is unique to that identity, though, so for your case it is equivalent to `oid`.